The compiler rejects one array in a catering company's Rust menu planner. The developer uploaded a supplier price list as a PDF and tried to put its document reference and a text question side by side in a single user message, but the two elements don't match.

The missing piece is `.into()`. In the Anthropic Rust SDK, `DocumentBlockParam::from_file_id` takes the ID of a file uploaded through the Files API, passed by reference as `&file.id`. Calling `.into()` converts it to a content block, one part of a message, that can share an array with `ContentBlockParam::text(...)`. Both types come from `anthropic::types::messages`:

```rust
use anthropic::types::messages::{ContentBlockParam, DocumentBlockParam};

let question = MessageParam::user([
    DocumentBlockParam::from_file_id(&file.id).into(),
    ContentBlockParam::text("Summarize this report."),
]);
```

The result is one user message holding both the PDF reference and the instruction.